**I figured SAML and SCIM were independent, so I was going to choose the SCIM email field for Claude in PingOne without looking at our SAML mapping. Any problem with that?**

Yes, the two have to match. It is critical that SAML and SCIM use identical attribute sources when PingOne connects to Claude. For SCIM provisioning, map `emails[primary].value` to the PingOne Email Address attribute. That is the same attribute the SAML application maps `email` to. A mismatch between the SSO (single sign-on) email and the SCIM email is a known troubleshooting issue, and the Claude Help Center article "Ping Identity SSO/SCIM email mismatch" addresses it. All of this applies to Enterprise plans and eligible Console organizations, the only ones where SCIM provisioning is available.